`anthropic` 1.x and 2.x, two major versions of the Claude API's Python SDK, send different API versions with their requests. Version 1.x sends `2023-06-01`, and version 2.x sends `2026-10-21`. The upgrade from 0.x to 1.x ends at 1.x. Reaching 2.x is handled as a separate API-version migration.